Jonas records coding tutorials. After each take he spends time in his video editor covering the email address and company name at the top of the terminal, then trimming the first-run welcome steps from footage shot on a fresh machine.

Claude Code has a demo mode that removes both chores and is useful when streaming or recording a session. Setting the `IS_DEMO` environment variable to `1` hides the user's email and organization name from the header and from `/status` output, and it skips onboarding.

Jonas records on Windows CMD, so he types:

```batch
set IS_DEMO=1
claude
```

On macOS, Linux, or WSL the first line is `export IS_DEMO=1`. Set in the shell like this, the variable lasts for that terminal session only.